`askWhenAutoModeCannotCheck` is an option that version 0.3.339 of the Claude Agent SDK for TypeScript added. It applies where the safety check of auto mode, the `auto` permission mode, isn't available. With the option, actions in that situation go to the `canUseTool` permission callback instead of being refused. It should be set only if a person answers `canUseTool`.